**Where a `sesrsc_` identifier comes from**

A string such as `sesrsc_011CZkZCKr6eXym1gWMPdQiu`, with its leading `sesrsc_`, is the resource ID shown for a GitHub repository resource of a Managed Agents session. The same sample body includes the timestamp `2026-03-15T10:00:00Z` twice, once under `created_at` and once under `updated_at`. These values appear in the example 200 response of the Claude API's beta endpoint Get Session Resource, where the identifier is returned in `id`.